Priya leads a small engineering team at a logistics company and has been asked to connect several AI agents into one process. She wants something to read before she sketches a design, ideally a piece that compares the options and is honest about what each one costs.

Anthropic published an article that fits on March 5, 2026, filed under the Claude Platform product and titled "Common workflow patterns for AI agents—and when to use them". It gives practical guidance on structuring agent tasks with three common workflow patterns: sequential, parallel, and evaluator-optimizer. For each pattern it covers the tradeoffs and the benefits. It also offers guidance on when each fits and how to combine them. The listed reading time is 13 minutes.